`AccessViolationException`, `ObjectDisposedException` and `BadImageFormatException` are the three runtime errors that the Zoom plugin's UI Integration Guide for Zoom Video SDK Windows lists for C++/CLI wrappers. The first, raised in a callback, means the garbage collector moved the managed object, and the fix is `gcroot<T^>` in the native handler. The second means the wrapper was used after Dispose, so the code should check the `m_disposed` flag. The third means an x86/x64 mismatch, solved by matching the Platform Target to the native SDK.